**Q: My C# admin script reads `group_type` from rate limits and `name` from roles. Are those still the right fields?**

Both have been deprecated in the Anthropic C# SDK, each in a release that added a newer field.

| Object | Deprecated | Added | Version |
|---|---|---|---|
| Rate limits | `group_type` | `group` with `display_name` | 12.49.0 (2026-09-18) |
| RBAC roles | `name` | `display_name` | 12.54.0 (2026-10-07) |

RBAC stands for role-based access control. For rate limits, move your script to `group`, which carries a `display_name`. For RBAC roles, read `display_name` on the role instead of `name`. Version 12.54.0 is the earliest C# SDK release that has both sets of new fields, so upgrade to it or a later version before changing the script.